**Using an interactive connector in a Claude conversation**

An interactive connector shows a connected service's app in a Claude conversation, and the steps for using one are the same in each Claude app. Select **+** in the message box, find the connector under **Connectors** or **Plugins**, and turn its toggle on if it is off. Then ask for something it can show, such as "Show my open tasks" for a task tracker. If Claude asks for approval of the tool, select **Allow once**, or select **Always allow** so that Claude doesn't ask about that tool next time.